**Capping spend, and the `model_not_budgetable` rejection**

A Claude Managed Agents session has no spending cap unless one is set when it is created. Setting a cap comes with a condition: a public list price must exist for the agent's own model and for the model of each agent it can call. If any of them lacks one, `POST /v1/sessions` (beta) rejects the request with reason `model_not_budgetable`. The enforced ceiling is the `budget` parameter, and its amount is counted in cents: a $5 limit is written "500".